The cold-start-interview skill in Anthropic's legal-clinic plugin (claude-for-legal repository) has Claude advise the supervising professor to connect a research tool before the first case review or memo. The scripted wording is: "Without one, I'll flag every citation as unverified — with one, I verify them against a current database." The way to connect depends on the product. In Cowork it is done under Settings → Connectors, and in Claude Code the user authorizes the tool when a skill prompts for it.